A plant that cannot answer some setup questions on the day still finishes configuring Claude for Manufacturing. The unanswered group is postponed and entered on a gaps list, which names each skill that will be limited until the information arrives. This holds for any group of questions, under the principle "Setup never blocks" in the plugin's `onboarding` skill.